The current Claude model lineup on Claude Platform has four members: Claude Fable 5.2, Claude Opus 5.6, Claude Sonnet 5.6 and Claude Haiku 5.5. They differ in price and intended workload, but they share a baseline of abilities. Each accepts text and images as input, and each produces text as output. Each also has multilingual capabilities and supports tool use, so these abilities remain available whichever of the four a developer picks.